**I assumed that once a request hits its token limit mid-thought, the only option is to rerun from scratch. True?**

There is another route, currently in beta. Resumable Messages let Claude continue the same reasoning in another request, so the work done so far carries forward.

The situation arises because thinking, the reasoning Claude does before it answers, counts toward `max_tokens` on the Messages API. A long stretch of thinking can use the entire limit before any answer begins. Resumable Messages address that case by letting the next request carry on the reasoning.

To make the cut-off less likely in the first place, raise `max_tokens` or lower effort, which controls how readily and how deeply Claude thinks.